An organization's primary owner accepting the Commercial Terms appears in Anthropic's Compliance API activity feed with `consent_type` set to `commercial_terms`. The same kind of entry covers other consents that a user grants for a specific entity, such as consumer health consent for an MCP server. Alongside `consent_type`, the strings `entity_id` and `entity_type` are required. In the results of `GET /v1/compliance/activities`, these grants have the type `user_consent_recorded`, as this fragment shows:

```json
{
  "type": "user_consent_recorded",
  "consent_type": "commercial_terms"
}
```